**`roles` entries when the provider serves many organizations**

The `roles` entries in a self-hosted Claude Managed Agents issuer entry are the only barrier against outsiders when the identity provider uses one `issuer_url` for all its customers, as Google and GitHub Actions do. People outside your organization can obtain valid tokens from such a provider. If you upgrade from 0.17.0 or earlier, change that provider's issuer entry so it follows the rules for providers that other organizations share. The new release refuses to start with some unsafe entries, but others pass undetected.